**Does the reply to a wait call need `"status": "running"` or some special block type?**

Neither, in Anthropic's async tool loop tutorial for the Claude Messages API. The `wait` call gets an ordinary `tool_result` without a `status` field. The Python program picks one of three texts:

```python
if late_results:
    wait_answer = "A result arrived."
elif running:
    wait_answer = f"No news. The wait ended after {held_seconds} seconds."
else:
    wait_answer = "No call is running."
```

Here `late_results` holds final results of background calls that have finished, and `running` holds the calls still in progress. `held_seconds` is measured with `time.monotonic()` around the hold and converted to an integer. Each wait call in the response then receives `{"type": "tool_result", "tool_use_id": call.id, "content": wait_answer}`.